**Stages of agent adoption at a startup, as Anthropic lays them out**

In "Building AI agents for startups" (November 3, 2025), Anthropic describes a progression from small, supervised agent projects to high-stakes ones. An agent here means an AI system that manages a business process autonomously, with humans providing oversight.

**Stage 1: Supervised starter work.** The suggested entry point is an area that already has human oversight and where imperfect automation would not cause major problems. Agents lighten the load right away, and people verify what they produce.

**Stage 2: Shared systems.** When agents are doing real work and the team trusts them, the article says a startup can build something bigger: shared systems that operate across multiple functions. Anthropic's advice for this stage is to develop foundational, multi-purpose capabilities that address several problems, instead of a separate solution for every need. Such systems can eventually take on the complex, high-stakes processes that drive business outcomes.

**Stage 3: Readiness for larger challenges.** Anthropic marks this point by three conditions. Agents are handling real work across different parts of the business. Core capabilities have been built, refined and put to regular use by multiple people, showing that agents can deliver meaningful wins. The technical team has gained practical lessons from getting agents up and running.

**Stage 4: Building for the larger challenges.** The article says success here requires three capabilities incorporated from the start: building with modularity, making agent decisions visible, and keeping humans in the loop where it matters.